Suppose an MCP client receives a result labeled with a kind it has never seen. Model Context Protocol proposal SEP-2322 (Multi Round-Trip Requests, created 2026-02-03) says the client SHOULD regard that message as an invalid protocol response. New labels are still permitted, since an extension MAY introduce them, but what counts as supported MUST come from two places: the core protocol's own values and the values of supported extensions advertised through capabilities. These rules govern the `ResultType` values carried in a result's `resultType` field.